A graduate student contributing her first notebook to the Claude Cookbooks repository (anthropics/claude-cookbooks) asks a labmate what will happen, and in what order, when Claude catalogs it for her. The `add-registry` command, kept in `.claude/commands/add-registry.md`, gives Claude three steps for adding a notebook to `registry.yaml`.

First, Claude reads the notebook at the specified path to understand its content. Second, it checks that the author exists in `authors.yaml`, the file of author details keyed by GitHub username. Third, it generates the `registry.yaml` entry.

The third step draws on the first two. The entry's title can come from the notebook's first heading, its description summarizes what the notebook teaches, and its `authors` field uses the GitHub username gathered in step two. The student should therefore have her notebook's path and her GitHub username ready.